**Worked Example: An FLSA Back-Pay Skill in Claude for Legal**

Suppose a contributor to Anthropic's anthropics/claude-for-legal repository is testing a skill that computes back pay under the FLSA (Fair Labor Standards Act). The QA test passes, but the skill's instruction file, SKILL.md, says nothing about how to work out the regular rate.

**Diagnosis.** The repository's contributing guide uses this case as an example. A back-pay computation should not get the regular-rate formula right only because the model happens to remember §207(e). The guide's related rule of thumb concerns guardrails, the shared safety rules in a plugin's CLAUDE.md: if a QA test passes only because a guardrail fired, the behavior belongs in the SKILL.md directly. The guardrail remains in place ("belt and suspenders"), while the skill gains the knowledge it needs on its own.

**Fix 1: write the doctrine down.** "Put the doctrine in the skill" means an actual checklist and not an "and also think about" pointer. A mode that covers overtime covers the regular-rate formula, just as a mode that covers patents covers design patents. Here, a §207(e) checklist forces four items into every answer:

- the inclusions
- the 0.5× vs. 1.5× posture
- the liquidated-damages doubling
- the statute-of-limitations (SOL) lookback

**Fix 2: tag the number.** A provenance tag is a bracketed note on where a figure came from or what needs checking. The guide wants it attached to the number rather than the paragraph, since tags on surrounding prose get lost and tags on the load-bearing digit do not. The line carrying the back-pay figure gets:

```
[verify — consult wage-and-hour counsel before asserting or paying]
```

A computed date would instead have `[model calculation — verify against the notice clause]` beside it.